Reading that agent sessions shrink their own history with no setup, the developer of a warehouse inventory-audit agent plans to rely on that behavior. His company runs Claude on Microsoft Foundry (hosted on Azure), and audits involve many tool calls that could overflow the context window.

The no-setup behavior belongs to Managed Agents, where compaction is always on. Managed Agents, however, is not listed for threshold compaction on Microsoft Foundry (hosted on Azure), on Microsoft Foundry (hosted on Anthropic), or on Claude Models on Google Cloud (Google managed). On all three, the feature appears only for the Messages API, in beta.

There it is opt-in. He adds a `compact_20260112` edit in `context_management.edits`, sends the `compact-2026-01-12` header, and uses a listed model such as Claude Sonnet 5.5. The API then summarizes older context at 150,000 input tokens by default.